**Q: Users of my app can go back and fix a message they sent earlier, and I resend the corrected history to the Claude API. Anything that could object to that?**

Possibly. Edits to earlier turns of a Claude API conversation can be subject to prefix checks, which are part of preserved thinking. Whether your edit feature is affected depends on the kind of edit and on the model.

The details are at `https://platform.claude.com/docs/en/build-with-claude/preserved-thinking/prefix-checks.md`. It states which edits to earlier turns are checked and on which models. It then says what a failed check does on each model, so don't carry over what you saw on one model to another without looking. The page also explains how to handle both outcomes in your code.